**Q: I got a `compaction` block with `"content": null` from the Claude API. I figure I have to strip it out before the next request. Correct?**

You don't have to. In the Claude API's beta Messages API, a `compaction` block (a summary that stands in for the messages it summarizes) with null content can be sent back exactly as it was returned, and the server ignores it.

Whether null can occur depends on the `signature` field. A block without a `signature` has null `content` when no summary was produced. A block that carries a `signature`, as under the compact-2026-09-04 beta, never has null `content`. An unsigned block with no summary can look like this:

```json
{
  "type": "compaction",
  "content": null,
  "encrypted_content": null
}
```